The `stop_reason` values `"max_tokens"` and `"model_context_window_exceeded"` mark the two size failures of Claude API on-demand compaction (beta `compact-2026-09-04`), the feature that summarizes a conversation on request. The first means the summary was cut off, and the remedy is to resend with a larger `max_tokens`. The second means the summarization prompt had no room, so resend with shorter `instructions` or fewer messages. Neither returns a summary: the response is a 200 with empty `content`.